A developer rewriting a hosted agent's system prompt, or switching the model it uses, might look first at the sandbox settings. In Claude Managed Agents the environment config covers the sandbox, and neither setting is found there. Model and system prompt are grouped with tools and skills as parts of the agent's definition, and that definition is reusable and versioned. It is called the agent config.